**Linking stored logins to your own customer IDs**

A personal-finance app identifies customers by internal IDs like `usr_abc123`, and its developer needs a way to match each set of saved third-party logins to the right row in the user table.

Claude Managed Agents (beta, header `managed-agents-2026-04-01`) offers the vault, a collection of credentials belonging to one end user. It takes a `display_name` and optional `metadata`, which is the place for the internal ID. In Python:

```python
vault = client.beta.vaults.create(
    display_name="Alice",
    metadata={"external_user_id": "usr_abc123"},
)
print(vault.id)  # "vlt_01ABC..."
```

The call returns the whole vault record:

```json
{
  "type": "vault",
  "id": "vlt_01ABC...",
  "display_name": "Alice",
  "metadata": { "external_user_id": "usr_abc123" },
  "created_at": "2026-03-18T10:00:00Z",
  "updated_at": "2026-03-18T10:00:00Z",
  "archived_at": null
}
```

Vaults are workspace-scoped, so any API key with workspace access can reference this one when creating a session.